A retiring maintainer of a university's student records system knows things no file records, such as which module another department owns. Check 0 of the `modernize-preflight` command, in Anthropic's code-modernization plugin, collects that knowledge, reasoning that the most expensive modernization mistakes are things a person who knows the system answers in seconds. Claude asks only five questions, adds none, and accepts "don't know":

1. **Scope:** the whole system or a slice? If a slice, what outside depends on it, and is breaking those consumers acceptable?
2. **Build & test locally:** can this environment restore, build and run tests, and roughly how long does full CI take?
3. **Bespoke build infrastructure:** an internal package feed, code generator or build wrapper, and where is it documented?
4. **Prior attempts:** has anyone tried before, and what went wrong?
5. **Off limits:** what may not change in this pass?